`PostToolBatch`, `UserPromptSubmit` and `UserPromptExpansion` share one outcome when a Claude Code prompt-based hook returns `"ok": false`. The turn ends, and the `reason` from the response appears in the chat as a warning line. A prompt-based hook is a handler with `type: "prompt"`, for which Claude Code sends your prompt and the hook's input data to a Claude model and acts on the JSON decision it returns.